**Model Improvement setting**

Model Improvement is an option in Claude's Privacy Settings for consumer plans such as Free, Pro and Max. Enabling it is how a user chooses to let Anthropic use their chats and coding sessions to improve Claude. The consumer policy also applies to Claude Code when it is used from an account on one of those plans. The option has one stated exception: Incognito chats are not used to improve Claude even while Model Improvement is turned on.